**Q: I break out of my event loop whenever the Claude Managed Agents session goes idle, since idle means done. Is that right with async tools?**

Not always. A `session.status_idle` event has a stop reason, and when `event.stop_reason.type` is `"requires_action"`, a tool call is waiting on your client. The turn hasn't finished, so a client using async tools (background tool runs in Managed Agents, in beta) must keep reading. Exit on idle with any other stop reason, such as `end_turn`, or on `session.status_terminated`. In Python:

```python
for event in stream:
    match event.type:
        case "session.status_idle":
            if event.stop_reason.type != "requires_action":
                print(f"Session idle: {event.stop_reason.type}")
                break
        case "session.status_terminated":
            break
```

Here `stream` comes from `client.beta.sessions.events.stream(session_id)`.